A front-end developer at an events agency is asked to show a client's Zoom meeting in the browser with the agency's own layout of video tiles. He assumes the Video SDK fits, since the job involves custom video.

The `zoom-general` skill in the partner-built Zoom plugin for Claude points elsewhere. It routes a custom web UI for a real Zoom meeting to `zoom-meeting-sdk-web-component-view` and lists `zoom-video-sdk` as the path not to take. The guardrail turns on wording: if a prompt says **meeting** together with custom UI, video, layout or embed, the component view skill is preferred. The skill's own example shows the result:

```
Build a custom video UI for a Zoom meeting on web
-> zoom-meeting-sdk-web-component-view
```

The agency's call is an actual Zoom meeting, so that rule applies to him.